**One page of a manual, a few rows of a table**

A question about a long manual may depend on a single page, and a question about a spreadsheet on a small part of it. On the Claude API, the manual case is handled by a tool that hands back only the needed page or fields, so the remaining text never enters Claude's context. The table case is handled by letting Claude query the file in a sandbox, through code execution. Compare results and timing on an eval, since the model may use turns fetching what it once read inline.